**Which headers should my gateway forward so that Managed Agents webhook verification works behind it? Just one signature header?**

Forward three. Every Managed Agents webhook delivery is HMAC-signed and carries `webhook-id`, `webhook-timestamp` and `webhook-signature`. Pass the headers through untouched and hand them to the SDK's `client.beta.webhooks.unwrap()`. In Python with Flask:

```python
event = client.beta.webhooks.unwrap(
    request.get_data(as_text=True),
    headers=dict(request.headers),
)
```

Don't write your own check against a single `X-Webhook-Signature` header, because that is not the wire format. The body needs the same care as the headers: `unwrap()` must get the raw request body, since re-serialized JSON changes the bytes and breaks the signature check.